One question, asked before the chain of skills is locked, is how the partner-built Zoom plugin for Claude says to deal with an ambiguous query. Claude is instructed to ask that disambiguation question first and to fix the sequence of skills afterward. The condition matters: the step is triggered by ambiguity in the query. It is the fourth step in "Interview Answer: Routing with zoom-general", the `zoom-general` routing reference in the anthropics/knowledge-work-plugins GitHub repository.